**I wrote `type: "multiagent"` from memory while enabling dynamic workflows in Claude Managed Agents. Is that the right string?**

No, the string has a suffix. The `multiagent` type for dynamic workflows is `multiagent_20261001`, and the full setting on the agent reads:

```
multiagent: {type: "multiagent_20261001", workflows: {type: "enabled"}}
```

Notice that there are two `type` fields. The outer one belongs to the `multiagent` object and takes `multiagent_20261001`. The inner one belongs to `workflows` and takes `enabled`, which switches on dynamic workflows, the feature that lets the agent run many agents in phases as a background workflow run. Copy the outer value exactly, including the underscore and all eight digits.